# Review comments on settings for the `cma-sandboxes` chart

A teammate proposed settings for three clusters that will run self-hosted Claude Managed Agents sandboxes through the `cma-sandboxes` Helm chart. The review follows.

**Cluster A: GKE Autopilot on default DNS, proposed `gke.dns: nodeLocalCache`.** Please change this. Autopilot defaults to Cloud DNS for GKE, and a cluster on Cloud DNS sets `gke.dns: cloudDns`. NetworkPolicy enforcement is covered, because Autopilot has Dataplane V2.

**Cluster B: GKE Standard with Calico, kube-dns and NodeLocal DNSCache, proposed `gke.dns: nodeLocalCache` plus hostname egress mode.** The DNS value is correct for this setup, which is common because new clusters run NodeLocal DNSCache by default from 1.34.1-gke.3720000. Calico satisfies the rule that the cluster enforce NetworkPolicy. It does not support the second request: the optional hostname egress mode needs Dataplane V2.

**Cluster C: neither GKE nor EKS, no runtime named.** This cluster needs a RuntimeClass for gVisor or another sandboxed runtime, and its name belongs in `runtimeClass.name`. Confirm as well that the upstream Agent Sandbox controller is installed and that the network plugin (CNI) enforces NetworkPolicy.

**General remarks.** The chart's `examples/` directory contains a complete settings file for each kind of cluster, which makes a better starting point than an empty file. Look up any unfamiliar setting in `values.yaml`, where every one is documented. Misspelled setting names are refused by `values.schema.json`.